A tabletop role-playing app uses Claude as its game master. Routine dice narration goes to a cheaper model and plot twists go to a stronger one, all inside a single campaign conversation. The developer resends the full history each turn, including the `thinking` blocks that hold the models' earlier reasoning, and has only planned for history edits.

On the Claude API, preserved thinking applies two checks to replayed `thinking` blocks. The prefix check asks whether the conversation before a block is unchanged. A harness that sends one conversation to several models also meets the model check, which asks whether the current model can read blocks from the model that produced them. The two checks share the same response. The model check matters for cost routing like this app's, for a fallback when the primary model is unavailable, and for an upgrade from the model a conversation started on.